**When and where the Claude for Microsoft 365 add-in appears**

The Claude for Microsoft 365 add-in can take up to 72 hours to appear for assigned users after an admin finishes a custom manifest deployment in the Microsoft 365 Admin Center. Those users may need to restart Excel, PowerPoint, Word, or Outlook to see it. In Excel, PowerPoint, and Word it is under Tools, Add-ins on Mac and under Home, Add-ins on Windows. In Outlook it appears in the message ribbon when an email is open.